Tomás was just promoted to lead an inside sales group and asks Claude about "my team" without naming anyone. Claude has to work out which reps he means.

The manager-report skill in the Common Room plugin (Anthropic's knowledge-work-plugins repository) settles this once per conversation, in two lookups. Claude first calls `commonroom_list_objects` with objectType `Me`, which returns the caller's `id` and `personas`. It then lists objectType `Persona` to find the teams he manages, using this filter with his id in place of `<Me.id>`:

```json
{"type":"and","clauses":[{"type":"stringFilter","field":"managedBy","params":{"op":"eq","value":"<Me.id>"}}]}
```

The ids that come back are passed to the analytics queries as `filters.personaIds`. Sub-teams are included, so any group nested under a team Tomás manages shows up in his numbers too.